Two interrupted attempts at the same query leave two unfinished files, and the math-proof plugin's `/math-proof:siege` skill keeps both. Length decides the naming. Its bookkeeping script puts the longer one at `DIR/{Q}.partial.md`, where `DIR` is the run directory and `{Q}` the query's stem, and the query's status remains "partial". The remaining file is placed next to it as `DIR/{Q}.partial.prev.md`.